**Q: How do I turn off sensitivity label blocking in Claude completely, without removing labels one at a time?**

Disconnect your Microsoft Entra tenant from Claude. Sensitivity label blocking, the Enterprise plan beta that stops Claude from working with content carrying chosen Microsoft Purview labels, then stops blocking all of your Claude organization's labels.

Two things outlast the disconnect. If another Claude organization is connected to the same tenant, the labels that organization blocks stay blocked in the Microsoft 365 connector, so your people may still see refusals there. The approval you gave Claude in Microsoft Entra also remains in place until someone removes it in Microsoft Entra itself.